# Code review: a helper script for building Claude Agent SDK for Python wheels

A developer cloned anthropics/claude-agent-sdk-python and wrote a helper that builds a wheel, Python's built package format, for a product the team offers to customers. The stated goal was to bundle Claude Code CLI 2.0.0.

```bash
pip install build
python scripts/build_wheel.py --version 2.0.0
```

**Comment on line 1.** A dependency is missing. Local wheel builds of this SDK call for both `build` and `twine`, so the line should read `pip install build twine`.

**Comment on line 2.** The flag does not match the goal. `--version` builds with a specific version of the package, as in `python scripts/build_wheel.py --version 0.1.4`. Choosing the Claude Code CLI version is the job of `--cli-version`.

The corrected helper:

```bash
pip install build twine
python scripts/build_wheel.py --cli-version 2.0.0
```

**Suggestion.** Two other flags control how the bundled CLI is handled. Running `python scripts/build_wheel.py --skip-download` reuses the CLI that is already there instead of fetching it, and `python scripts/build_wheel.py --clean` clears out the bundled CLI once the build is done. The complete option list comes from `python scripts/build_wheel.py --help`.

**Note on terms.** Since this wheel will power something customers use, the reviewer pointed out that Anthropic's Commercial Terms of Service govern use of the Claude Agent SDK for Python, and that this covers products and services made available to your own customers and end users. The exception is a specific component or dependency whose LICENSE file indicates a different license, which applies to that component.